Rafael is designing the error states for a bicycle-repair chat that streams answers from the Claude Messages API. The engineers already retry a broken answer by sending the saved text and asking Claude to continue. He wants to know what a rider should see when that fails too.

There are two such dead ends. The app may be unable to resume, for instance when one word or less arrived before the interruption. Or the resumed stream may not finish, which shows as a `stop_reason` (the reply's reason for stopping) other than `end_turn`. In either case, the app can offer to send the rider's question again.

One outcome needs an extra step. If the `stop_reason` is `refusal`, Claude declined to respond, and the app should also clear the text from the screen. The resume method itself works for text only, on Claude 4.6 and later models.